**Q: I asked a Claude skill to build a spreadsheet through the API, and the response doesn't seem to contain the spreadsheet. Where did it go?**

The response carries a reference to the file, and you fetch the file separately. According to the Claude Skills Cookbook (`skills/README.md` in the `anthropics/claude-cookbooks` repository), when Skills create documents such as Excel, PowerPoint or PDF files, they return `file_id` attributes in the response, and you must use the Files API to download the files.

The cookbook lays the process out in four steps:

1. Skills create files during code execution.
2. The response includes a `file_id` for each created file.
3. You use the Files API to download the actual file content.
4. You save the content locally or process it as needed.